**Worked example: a SaaS peer sheet with the comps-analysis skill**

Suppose an analyst asks for a comparable company analysis of three SaaS companies and supplies no template, style guide or formatting preference. The comps-analysis skill, part of the Market Researcher agent plugin in Anthropic's anthropics/financial-services repository, would shape the sheet as follows.

Row 1 reads "[ANALYSIS TITLE] - COMPARABLE COMPANY ANALYSIS" with the title filled in. Row 2 names the three companies with their tickers, separated by "•". Row 3 gives the "As of" period and notes that figures are in USD millions or billions except per-share amounts and ratios, so a reader can interpret the numbers immediately.

Because the peers are SaaS businesses, two optional metrics fit: Free Cash Flow (FCF), suggested for SaaS and capital-intensive companies, and Rule of 40, meant specifically for SaaS. FCF Margin can show cash generation efficiency. Net Income is suggested for mature, profitable companies, and CapEx metrics for asset-heavy industries. The ratios are formulas, with the first two always calculated:

```excel
Gross Margin (F7): =E7/C7
EBITDA Margin (H7): =G7/C7
FCF Margin: =[FCF]/[Revenue]
Net Margin: =[Net Income]/[Revenue]
Rule of 40: =[Growth %]+[FCF Margin %]
```

The skill's "Golden Rule" asks that each ratio divide by revenue or by another value on the same sheet.

With no other guidance, the default palette applies. The section header "OPERATING STATISTICS & FINANCIAL METRICS" gets dark blue (`#1F4E79` or navy `#17365D`) across the full row with white bold text. Column headers get light blue (`#D9E1F2` or similar) with centered black bold text, company rows stay white, and statistics rows get light grey (`#F2F2F2`) with black text and left-aligned labels. Greens, oranges and reds stay out.